Testing his warehouse inventory server in the MCP Inspector, Tomás runs a tool and sees no result. A dialog opens instead, and he wonders whether the call has hung.

It is waiting for him. His tool uses multi-round tool results (MRTR), a feature of modern (2026-07-28) MCP connections in which a tool returns `input_required` with an embedded request rather than a final result. The Inspector drives MRTR manually. Each round pauses at the pending-request modal, the dialog that the web client opens whenever a request is waiting on you, tagged `input_required`. Answering it retries the original request.

Afterwards Tomás can open the Protocol tab, which groups the whole exchange as one MRTR conversation. For a call with one question, both `tools/call` rounds sit inside it, Round 1 tagged `input_required` and Round 2 `complete`. Unrelated traffic stays outside the group.